Batching, which sends requests through Claude Platform's Batch API at 50% off with results inside 24 hours, is the free cost lever that comes right after prompt caching for unattended agent work. That category includes evaluation runs, backfills and scheduled jobs. Most other cost levers can be used alongside batching. Three things cannot: fast mode, message threads, and Claude Managed Agents sessions.